An engineer hunting for edits that invalidate Claude's earlier reasoning may come across code that deleted a secret from a conversation and then removed thinking blocks. That change should stay. Erasing a secret, or personal data that has to be deleted, from each message, each summary, `system` and `tools` is a deliberate safety step, and so is deleting the later `thinking` and `redacted_thinking` blocks (the whole set when `system` or `tools` held the text). Restoring the text to make the old blocks valid again gets the priorities backwards: preserved thinking on the Claude API never justifies retaining a secret.